A tester at a corporate training firm asks, as a participant, for captions to be switched on. The host application writes one line to the console and does nothing else. She wants to know whether to file a bug and where the yes-or-no decision belongs.

The application was built from the Zoom plugin's Windows Meeting SDK captions example in anthropics/knowledge-work-plugins, and it behaves as that example does. The handler `onStartCaptionsRequestReceived`, called when someone requests to start captions, receives an `ICCRequestHandler*`. A comment marks it as the place where the host can approve or deny the request, but the example only logs that the request arrived. The firm's developers have to add the decision there themselves.

```cpp
void ClosedCaptionControllerEventListener::onStartCaptionsRequestReceived(
    ICCRequestHandler* handler
) {
    std::cout << "Caption start request received" << std::endl;
    // Host can approve or deny here
}
```